**Connected, but missing the house rules**

Rosa manages releases and has connected Claude Code to Slack through MCP, the protocol that links Claude to external services. Claude can post now, but she retypes the team's announcement format before every message.

MCP and skills work well together here. MCP supplies the tools for the external service, and a skill, which holds knowledge and workflows, teaches Claude to use those tools effectively. Rosa writes a skill containing the team's message formatting rules as a workflow, then triggers it with:

```
/post-to-slack
```

The MCP server provides the Slack tools, and the skill supplies the format. The same pairing helps her colleague who queries a database through MCP: a skill with the team's database schema and query patterns gives Claude the knowledge to use those query tools well.